**Q: Does Anthropic's financial services repo have anything for producing the performance reports we send to clients each quarter?**

Yes. The GitHub repository anthropics/financial-services includes a skill named client-report, part of the meeting-prep-agent plugin. Its instruction file is at `plugins/agent-plugins/meeting-prep-agent/skills/client-report/SKILL.md`. The skill generates professional client-facing performance reports containing portfolio returns, allocation breakdowns and market commentary, and it is described as suitable for quarterly or annual distribution. The repository's README notes that its agents draft work product for review by a qualified professional, that every output is staged for human sign-off, and that nothing in the repository constitutes investment, legal, tax or accounting advice.